Why would building a beta request in Java throw before anything reaches the Claude API? One cause is a tool class whose generated JSON schema contains something the Anthropic Java SDK refuses, for instance a field of type `Map`, or the keywords `minimum`, `pattern` or `default`. The exception is an `IllegalArgumentException`, and it comes from the local tool JSON schema validation that `addTool()` performs by default on the beta `MessageCreateParams` builder. The local rules are near to, but not the same as, the API's supported JSON Schema subset. Passing `JsonSchemaLocalValidation.NO` as a second argument leaves that tool's check to the API.